Coordinating a Model Context Protocol (MCP) specification release takes access to repositories, release tooling, the proposal review queue and communication channels. Core Maintainers are responsible for granting whatever of this kind the job needs, and they extend an invitation to every one of their meetings as well. The recipients are the two release managers, primary and secondary alike, as set out in SEP-3398 (Release Cycle Updates), which was accepted on 2026-10-14.